**Same library release on every benchmark run**

A web-framework benchmarking site wants its agent to test identical releases each week, so that score changes reflect the code under test. The developer wrote `==` after every package name and wonders whether that works everywhere.

It does not carry over. The `packages` field of a Claude Managed Agents (beta) cloud environment supports pinning, and the syntax depends on the package manager. `pip` uses `==`, `cargo` and `npm` use `@`, and `gem` uses `:`. A `go` entry is a module path, and `apt` installs system packages through apt-get. In Python:

```python
environment = client.beta.environments.create(
    name="framework-bench",
    config={
        "type": "cloud",
        "packages": {
            "apt": ["graphviz"],
            "cargo": ["hyperfine@1.18.0"],
            "gem": ["rails:7.1.0"],
            "go": ["golang.org/x/tools/cmd/goimports@latest"],
            "npm": ["express@4.18.0"],
            "pip": ["sqlalchemy==2.0.30"],
        },
        "networking": {"type": "limited", "allow_package_managers": True},
    },
)
```

`limited` networking requires `allow_package_managers` here, or the request fails with a 400 error.